The `400` message that a self-hosted Claude Managed Agents server returns for a refused agent with web tools carries its cause at the end. An ending such as `web_search is turned off` means that web tools are off. Turn them on, or set `"enabled": false` in the agent's entry for that tool. An ending that names a domain that isn't allowed, or a maximum content size, means that the agent goes beyond the server's limits on what agents can read. In that case, update the agent so that it stays within those limits.